**Does the laptop need to stay on?**

Before leaving the office, a graduate student on Linux wants Claude to gather conference deadlines from a dozen websites. He plans to quit everything and shut down, reasoning that the task runs in the cloud anyway.

The feature for this job is Claude's built-in browser, which lets Claude visit pages beside the conversation. It comes with Claude Desktop for macOS, Windows, and Linux (beta), so his system is covered, with Linux in beta. It's available on Pro, Max, Ultra, Team, and Enterprise plans, unless an organization's owner has turned it off.

His shutdown plan is the part to change. The Claude Desktop app must stay open and online while Claude browses, even if the task runs in the cloud. He should leave the app running and the computer connected until the browsing is done.